**Where do I find the trust policies for hand-built EFS roles?**

*New to this project. My predecessor didn't use CloudFormation or Terraform for our customer-owned S3 bucket, and now the IAM roles Anthropic uses are missing. I don't know what they should allow.*

Look for the file from the **Connect storage** dialog. When a customer-owned Amazon S3 bucket for Enterprise Frontier Safeguards (beta) was set up with your own tooling, that file holds the trust policies and permissions that the roles need. Create the roles again under the same names they had, and apply those trust policies and permissions, so the roles end up exactly as they were.

If nobody kept the file, contact your Anthropic account team.